**Claude Code v2.1.334 and v2.1.287: earlier context behavior on a Claude apps gateway**

Two version boundaries matter for terminal sessions signed in to a Claude apps gateway. Before v2.1.334, Claude Code compacted sessions with the 1M context window at about 967K tokens. Before v2.1.287, it treated the Opus and Fable models as having a 200K window unless the model ID ended in `[1m]`. Updating to v2.1.334 or later brings the current defaults.